The Credibility Assessment is a standalone section in the memo template of the internal-investigation skill, which belongs to the employment-legal plugin in Anthropic's claude-for-legal repository. It does not cover every witness. It addresses only those whose credibility is determinative, and the template defines that term: credibility is determinative where the finding on an issue depends on which account is credited.